A developer working in Claude Code may want to look through database branches and schema, query live data, spot slow queries or check account details without switching tools. Each of those tasks, together with browsing organizations and databases and getting organizational information, is covered by the PlanetScale plugin, which relies on PlanetScale Insights to find the slow queries.